**Choosing poll, push or webhook delivery for an MCP event type**

Only the delivery modes that an event type supports can be picked when subscribing in the MCP Inspector web client, out of poll, push and webhook. Alongside that choice you fill in arguments, set the mode's options, and review the input schema, payload schema and request headers. Seeing **Unsubscribe** where **Subscribe** was means your entries match a running subscription. All of this belongs to the subscribe form of the Events tab, shown for modern-era MCP servers that declare the Events extension.